**I added both M365 MCP for Claude apps to our Entra tenant and opened one consent link. That covers the whole Microsoft 365 connector, right?**

Not yet: manual admin consent for Claude's Microsoft 365 connector takes two visits, one per app. A Microsoft Entra Global Administrator opens each URL below in a browser, with your organization's tenant ID in place of `{your-tenant-id}`.

M365 MCP Client for Claude:

```
https://login.microsoftonline.com/{your-tenant-id}/adminconsent?client_id=08ad6f98-a4f8-4635-bb8d-f1a3044760f0
```

M365 MCP Server for Claude:

```
https://login.microsoftonline.com/{your-tenant-id}/adminconsent?client_id=07c030f6-5743-41b7-ba00-0a6e85f37c17
```

At each address, a prompt asks for consent, on behalf of the organization, to the delegated permissions that the integration requires. Check the `client_id` of the link you already used, then visit the other one.